**Memory versions in Claude Managed Agents**

A memory version is the immutable record that Claude Managed Agents creates for every write to a memory store, the persistent file directory that sessions attach. Each version is recorded together with the session that made the write. Because versions cannot be altered, they form a history that an application can audit to see how a store's files changed. Memory stores are part of the Claude Managed Agents public beta, and the API may change before general availability.